**Sending HTTP Basic instead of Bearer through Sandbox Runtime's proxy**

An upstream that expects HTTP Basic can be served by Anthropic Sandbox Runtime's proxy if the decider process provides the base64 of `user:password` as the credential value, which then leaves as `Authorization: Basic <value>`. Requests to `github.com` with a credential of class `github` also use Basic, under the user name `x-access-token`, without any flag. Credentials of other classes leave as `Authorization: Bearer <value>`. To move a class from Bearer to Basic, the host lists it in the `--basic-credential-class` flag of `srt-proxy`.